**I'm porting our Claude linked billing error handling from Java to Go and can't find an equivalent of `PaymentRequiredException`. Is it missing?**

Go's Anthropic SDK has a single type, `*anthropic.Error`, for every status, so check its `StatusCode` for `402` or `403`. The other SDKs have one class per status, and each class covers every error with that status:

| SDK | `402` | `403` |
| --- | --- | --- |
| Default name | `PaymentRequiredError` | `PermissionDeniedError` |
| Ruby | `Anthropic::Errors::PaymentRequiredError` | `Anthropic::Errors::PermissionDeniedError` |
| Java, PHP | `PaymentRequiredException` | `PermissionDeniedException` |
| C# | `AnthropicPaymentRequiredException` | `AnthropicForbiddenException` |

The status alone doesn't identify the specific refusal in Claude Platform OAuth linked billing (beta). For that, call `ErrorCode()` in Go, where you called `errorCode()` in Java.